`disableDeepLinkRegistration` in Claude Code takes the string `"disable"` as its value, not a Boolean. You can place it in any settings file: `~/.claude/settings.json`, `.claude/settings.json`, `.claude/settings.local.json`, or the managed settings your organization deploys. The key is unset by default, and in that state Claude Code registers the `claude-cli://` protocol handler used for deep links.

```json
{
  "disableDeepLinkRegistration": "disable"
}
```